A freelance marketing consultant read Anthropic's announcement about tailoring Claude to a job role and wondered whether he qualified, since he pays for Claude as an individual and has no company behind him. At its announcement, plugin support in Cowork was available for all paid Claude users, which included him. It came with a label: Anthropic released it as a research preview. Plugins are bundles of skills, connectors, slash commands, and sub-agents that turn Claude into a specialist for a role, team, and company. Anthropic offered paid users three ways to begin: start with its open-source collection of 11 plugins, customize them, or build something entirely new. The consultant could start with the Marketing plugin from that collection.